**Exploring how the world uses Claude from within Claude**

Someone who wants to explore public data on how the world uses Claude can add a read-only plugin to Claude for that purpose. It runs queries against Anthropic's public dataset of Claude usage across countries, occupations, and tasks. Both the dataset and the plugin are named Anthropic Economic Index, and the plugin's listing, with its "Add to Claude" link, is in the Claude marketplace on claude.com.